**Q: My session starts in one permission mode, and later I want to move it to `bypassPermissions` with `setPermissionMode()`. Do I need to set anything up beforehand?**

Yes. In the TypeScript Agent SDK, switching a session that started in another permission mode to `bypassPermissions` through `setPermissionMode()` requires the `allowDangerouslySkipPermissions` option. It is a boolean in the `Options` object for `query()`, and it defaults to `false`, so you have to set it explicitly:

```typescript
import { query } from "@anthropic-ai/claude-agent-sdk";

const session = query({
  prompt: "Refactor the utils folder",
  options: { allowDangerouslySkipPermissions: true },
});
```

Even after the switch, scoped rules in `disallowedTools`, such as `"Bash(rm *)"`, keep denying matching commands as written, since they apply in every permission mode.